**Q: We enabled Prometheus metrics through the server Helm chart for self-hosted Claude Managed Agents. It's localhost-only, so other pods can't see it, correct?**

The localhost default doesn't apply to your setup. `localhost:9464` is the address used when you set `OTEL_METRICS_EXPORTER` to `prometheus` and give no address. When you turn the endpoint on through the server Helm chart, it listens on port 9464 of every server pod.

The endpoint asks for no credential. Anything with a route to a server pod's address can reach it, unless a NetworkPolicy blocks that traffic. To limit access to your scraper, use a NetworkPolicy that blocks other traffic to port 9464 on the server pods.